**A Cowork session's CLAUDE.md and global instructions**

A session's CLAUDE.md file in Cowork was separated from the user's global instructions in Claude Desktop v5.1231.0 (2026-11-10). After that release, edits that Claude made to the session's CLAUDE.md no longer updated the global instructions. Settings is the place where a user changes the global instructions.